On rollout day for company-issued tool logins, an IT project manager pulls two views of the same date. The per-person view shows numbers in the login columns, while the view split by Claude app shows blanks. She suspects a bug.

The gap follows from how the beta Get Connector Usage endpoint (Claude Enterprise plan, `read:analytics` scope) handles managed-token mint events, which occur when a managed credential is provisioned for a user's use of a connector. These events carry user attribution but no surface attribution. They count as observed auth activity on `user_id` and `rbac_group_id` cuts, credited to the user the credential was provisioned for. On any cut that groups or filters by `product` they never count, so `managed_auth_distinct_user_count` and `individual_auth_distinct_user_count` can stay null there. She tracks the rollout by group instead:

```bash
curl -G https://api.anthropic.com/v1/organizations/analytics/connectors \
    --data-urlencode 'date=2026-09-15' \
    --data-urlencode 'group_by[]=rbac_group_id' \
    -H "Authorization: Bearer $ANTHROPIC_API_KEY"
```